# Questions about Claude Code's interface after 2.1.160, 2.1.161 and 2.1.162

**I typed "workflow" and nothing started. What happened?**
Claude Code 2.1.160 renamed the keyword that triggers a dynamic workflow from `workflow` to `ultracode`. The old word no longer sets off a run. Describing the request in your own words still works, and the trigger keyword appears in violet in the prompt input.

**Why does clicking a slash command no longer run it?**
Since 2.1.162, a click in the autocomplete menu places the command in your prompt. Press Enter to run it.

**Where did Windsurf go in the `/ide` menu?**
It is listed as Devin Desktop. Version 2.1.162 adopted the editor's new name there, in `/terminal-setup` and in `/scroll-speed`.

**Some claude.ai connectors are missing from `/mcp`. Were they removed?**
They are collapsed. From 2.1.161, connectors you have never signed in to sit behind the "Show unused connectors" row.

**How can I tell whether my effort level will carry into new sessions?**
As of 2.1.162, `/effort` confirms when the level you chose will persist as the default for new sessions.

**What replaced the Remote Control startup message?**
Version 2.1.162 replaced it with a persistent pill in the footer, which links to the session.

**Does middle-click paste work on Linux in fullscreen mode?**
Version 2.1.161 made fullscreen copies go to both the clipboard and the PRIMARY selection, which is what middle-click pastes. Claude Code uses `wl-copy`, `xclip` or `xsel` when available.